**`Authorization` and `Content-Type` for Update Workspace Member**

`Authorization` and `Content-Type` are two headers in Anthropic's example request to Update Workspace Member, the beta Claude API endpoint for changing a User's workspace role. `Authorization` authenticates the call with the word `Bearer` followed by the API key stored in `$ANTHROPIC_API_KEY`. `Content-Type` is set to `application/json` because the body is JSON.

```bash
-H 'Content-Type: application/json' \
-H "Authorization: Bearer $ANTHROPIC_API_KEY"
```